**Why is Claude blocking a label our organization never chose?**

*Odd one: we blocked two Purview labels, but Claude for Word refuses a document with a third. Another business unit has its own Claude organization on our Entra tenant. Could that be related?*

It can be. With sensitivity label blocking, an Enterprise plan feature, the Claude add-ins for Excel, PowerPoint, Word, and Outlook block labels for members who are signed in with an account in the Claude organization that chose them. When a second Claude organization has also connected the same Microsoft Entra tenant, the add-ins block the labels chosen by either organization. A Microsoft Purview sensitivity label on the other unit's list is therefore blocked for your signed-in members as well.